Feeding and dosing at a public aquarium are functions that an agent can request. The Rust code handles "allowed", "ask first" and "denied", and the developer must decide what happens when a request comes with none of the three.

In Claude Managed Agents (beta), `evaluated_permission` on an `AgentCustomToolUse` event is optional. The match needs a final arm for `None` or a value that the code does not recognize, and that arm must not run the tool.

```rust
// Last arm of: match &call.evaluated_permission
other => {
    let problem = format!("Not running {}: its permission is {other:?}", call.id);
    return Err(anthropic::Error::other(problem));
}
```

It follows the arms for `Some(Permission::Allow)`, `Some(Permission::Ask)` and `Some(Permission::Deny)`, where `Permission` is `BetaManagedAgentsAgentEvaluatedPermission`. Returning the error ends the client's loop and reports the call's ID and the unexpected value. It does not close the session, which stays open.